**Worked example: one Go runner with a local tool and MCP tools**

A travel helper on the Claude API needs a weather lookup written in Go, plus whatever tools a local MCP server offers. The Go SDK's tool runner (`BetaToolRunner`, beta) accepts a `[]anthropic.BetaTool`, and both kinds of tool fit in that slice.

For the weather tool, nobody writes a JSON schema. It is generated automatically from the struct's `jsonschema` tags:

```go
type GetWeatherInput struct {
    City string `json:"city" jsonschema:"required,description=The city name"`
}

weatherTool, err := toolrunner.NewBetaToolFromJSONSchema(
    "get_weather",
    "Get current weather for a city",
    func(ctx context.Context, input GetWeatherInput) (anthropic.BetaToolResultBlockParamContentUnion, error) {
        return anthropic.BetaToolResultBlockParamContentUnion{
            OfText: &anthropic.BetaTextBlockParam{Text: "Sunny in " + input.City},
        }, nil
    },
)
if err != nil { log.Fatal(err) }
```

Next comes the connection. With `mcpsdk "github.com/modelcontextprotocol/go-sdk/mcp"` imported, the program creates a client and opens a session to the `mcp-server` command:

```go
mcpClient := mcpsdk.NewClient(&mcpsdk.Implementation{Name: "my-app", Version: "1.0.0"}, nil)
session, err := mcpClient.Connect(ctx, &mcpsdk.CommandTransport{Command: exec.Command("mcp-server")}, nil)
if err != nil { log.Fatal(err) }
defer session.Close()
```

Closing early would be a mistake, because the session must stay open until the runner has finished. For that reason the runner executes inside the same function as the `defer`.

Finally, the loop converts each server tool with `mcp.NewBetaTool` from `github.com/anthropics/anthropic-sdk-go/v2/mcp` and appends it after the weather tool. Here `params` is the request's `anthropic.BetaMessageNewParams`:

```go
tools := []anthropic.BetaTool{weatherTool}
for mcpTool, err := range session.Tools(ctx, nil) {
    if err != nil { log.Fatal(err) }
    tool, err := mcp.NewBetaTool(mcpTool, session)
    if err != nil { log.Fatal(err) }
    tools = append(tools, tool)
}
runner := client.Beta.Messages.NewToolRunner(tools, anthropic.BetaToolRunnerParams{BetaMessageNewParams: params, MaxIterations: 5})
```